**Answering from search when a link won't open**

A content marketer pastes a competitor's announcement into Slack and asks Claude for a summary. Claude says the website isn't allowed. He starts copying the article into the thread paragraph by paragraph.

There is often a quicker route in Claude Tag, the way teams work with Claude in Slack: ask Claude to search for the page. Web search runs on Anthropic's servers and needs no setup. A search brings back content from the pages it matches, so Claude can often answer from what the search returned even though it can't open the link itself. He might write `@Claude search the web for this announcement and summarize what you find`.

Searching and opening a URL take different paths, so Claude may find that very page and still be unable to open it. Opening the link depends on the websites that his organization's setup allows.